Where the server lives and how to log in to it are recorded separately when a Claude Managed Agents agent uses an MCP (Model Context Protocol) server. The location is part of the agent, declared at agent creation as `type`, `name` and `url` with nothing about auth. The login material, the OAuth credentials, is stored in a vault and arrives only when a session is created, which keeps secrets out of reusable agent definitions. The agent-side array is `mcp_servers`, and the session-side field is `vault_ids`:

```json
{
  "agent": "agent_abc123",
  "environment_id": "env_abc123",
  "vault_ids": ["vlt_abc123"]
}
```